**Requesting a code review prompt from an MCP server**

Suppose a client wants a server's code review prompt templated with a two-line Python function. It puts `code_review` in `name`, places the function text in `arguments.code`, and fills the required `_meta` object with three keys prefixed `io.modelcontextprotocol/`: `protocolVersion`, `clientInfo` and `clientCapabilities`. Wrapped in a JSON-RPC envelope with the id `get-prompt-example`, the message becomes a `prompts/get` request of Model Context Protocol (MCP) version 2026-07-28.

```json
{
  "jsonrpc": "2.0",
  "id": "get-prompt-example",
  "method": "prompts/get",
  "params": {
    "_meta": {
      "io.modelcontextprotocol/protocolVersion": "2026-07-28",
      "io.modelcontextprotocol/clientInfo": {
        "name": "ExampleClient",
        "version": "1.0.0"
      },
      "io.modelcontextprotocol/clientCapabilities": {}
    },
    "name": "code_review",
    "arguments": {
      "code": "def hello():\n    print('world')"
    }
  }
}
```